**Q: Our support chats on the Claude API keep getting close to the token limit. I figured I'd have to write my own summarizer for old messages. Is there anything built in?**

Yes: server-side compaction. It automatically summarizes the earlier parts of a conversation on the server, which lets the conversation keep going past the context window limit. The context window is all the text the model can reference while responding, including the response it generates.

Compaction is the feature to pick when conversations regularly approach that limit, and it is the primary context management strategy for long-running conversations and agentic workflows. It is in beta, and it works with Claude 4.6 and later models and with Claude Mythos Preview, so check your model before relying on it.